# Decision guide: is this Claude Enterprise chat feature covered by the BAA?

This guide assumes a Claude Enterprise organization whose Primary Owner has activated HIPAA compliance and accepted Anthropic's Business Associate Agreement (BAA). Every "covered" answer below means covered as an Eligible Service under a version of the BAA accepted after 12/2/25.

**Are you using Chat, Voice, Web Search, or Research?**
All four are covered.

**Are you working in a project?**
Check which product the project belongs to. A project in chat is covered. A project in any other product is outside the BAA, even when members of your organization can open it.

**Are you creating an artifact?**
Location decides this one too. An artifact in chat is covered. Three kinds are not: published artifact pages, artifacts in Cowork (local mode), and artifacts in Code (local mode). Local mode refers to sessions that run on a member's own computer. Being able to reach these artifacts in your organization does not bring them under the agreement.

**Are you having Claude create a file or execute code?**
File creation and code execution is covered, with an exclusion for network access and the use of external websites.

| Feature | Covered | Left out |
| --- | --- | --- |
| Chat, Voice, Web Search, Research | Yes | No listed exclusion |
| Projects | In chat | Projects in other products |
| Artifacts | In chat | Published pages, Cowork (local mode), Code (local mode) |
| File creation and code execution | Yes | Network access, external websites |